Continued study of a retired model was possible by request after June 15, 2026. That day Anthropic retired Claude Sonnet 4 (`claude-sonnet-4-20250514`) along with Claude Opus 4, so all Claude API requests to either one produced an error. Developers on the Sonnet model were advised to upgrade to Claude Sonnet 4.6. Researchers who needed the original models could request ongoing access, and the channel for that request was the External Researcher Access Program.